Any one of `web_tools.max_content_tokens`, `web_tools.blocked_domains` or `web_tools.allowed_domains` sets a limit that covers every agent on a self-hosted Claude Managed Agents server. Each has a side effect: adding it also turns on the web tools, `web_search` and `web_fetch`, which are otherwise off by default. After you add a setting, apply the change. The allowed and blocked domain lists can't be used together.